**Claude Duet for Mac handles my calendar already, so I asked it to find a coworker in my Mac's contacts. Is there a permission I missed?**

You didn't miss a setting. Looking up people in your Mac's contacts isn't in Claude Duet for Mac yet. Calendar and Reminders are a separate feature, available on Pro, Max, and Ultra plans in the United States, which lets Claude read, add, change, and delete events and reminders after you allow it. Having that access doesn't give Claude a way to look people up in your Mac's contacts.